Reviews and analysis need only Read, Grep and Glob, so a subagent (a specialized Claude instance running in parallel) doing that work fits the Read-only level. Code generation and docs call for the Writing level, which puts Write on top of those three tools. Migrations and testing call for the Full level, which further adds Bash. This three-step, cumulative scheme is the Tool Access Guide in `subagent-templates.md`, a reference file of the claude-automation-recommender skill in Anthropic's claude-code-setup plugin.